**Since Claude Platform's OpenTelemetry API tracing qualifies for zero data retention, I figured it qualifies for HIPAA as well. Are those the same thing?**

They are separate statuses with different answers. API tracing, in which the Claude API exports OpenTelemetry spans to an endpoint that you configure, is eligible for zero data retention on `/v1/messages`, with restrictions for Covered Models. It is not HIPAA eligible.

That doesn't shut HIPAA organizations out of tracing entirely: they can export metadata. In practice, an organization with a HIPAA data-handling restriction with Anthropic might see spans that contain no prompts or responses even when the destination is set to **Full content**.